# Design note: server push in MCP and its dependence on transports

**Problem.** The charter of the Model Context Protocol (MCP) Tasks and Events Working Group (WG) names two ways that clients learn of server-side updates today: they poll, or they keep an SSE connection open.

**Direction.** The charter says that the group will specify a standardized callback mechanism, described as webhooks or similar, so that servers can push notifications once new data is available. Its ordering guarantees are to be defined and to hold on every transport.

**Constraint.** Delivery and ordering guarantees depend on transport capabilities, and callback semantics must be coherent across stdio, Streamable HTTP and any future transport. The Tasks and Events WG does not get there by changing transports itself. The wire format and the session model are owned by the Transports WG, and the two groups coordinate on transport-specific delivery behavior.

**Specification.** The design is written in SEPs, MCP's specification proposals, which define the trigger/callback mechanism, the lifecycle of a subscription, delivery semantics and the ordering guarantees for events. SEP-3415: Events Extension is the events specification.

**Supporting work.** Two further kinds of output are in scope. Reference implementations are SDK components that demonstrate both sides of the exchange, namely server-initiated notifications and client-side callback handling. Documentation comprises the Tasks specification along with specification sections on event-driven patterns and on migrating from polling-based approaches.